**My cert files are named `server.pem` and `server-key.pem`. Will the MCP tunnel chart pick them up if I load them into a Secret as is?**

Not under those key names. In manual mode, the Claude Platform MCP tunnel Helm chart (research preview) reads fixed keys. The Secret named by `external.serverCertSecretName` must contain `tls.crt` and `tls.key`, and the one named by `external.tunnelTokenSecretName` must contain `tunnel-token`, holding the token you got from the Claude Console. Map your files to the required keys:

```bash
kubectl -n mcp-tunnel create secret generic mcp-tunnel-cert \
  --from-file=tls.crt=server.pem \
  --from-file=tls.key=server-key.pem
```

```yaml
external:
  tunnelTokenSecretName: mcp-tunnel-token
  serverCertSecretName: mcp-tunnel-cert
```

You are free to rename the Secrets themselves, as long as these two values match.